**Our repo has an AGENTS.md for other coding agents. Will Claude Code use it?**

Yes, on Claude Code v2.1.277 or later, provided nothing takes priority over it. By default, Claude Code treats `AGENTS.md` as your project instructions only when it finds none of these three files in your working directory or any directory above it:

* `CLAUDE.md`
* `.claude/CLAUDE.md`
* `CLAUDE.local.md`

If even one of them exists, Claude reads your `CLAUDE.md` files and leaves `AGENTS.md` out, unless a `CLAUDE.md` imports it. Check parent folders as well as the repository root, because a `CLAUDE.md` higher up the path also counts. The **Project instructions** setting in `/config` changes this default.